Sometimes a project cannot use `ant apply` and has to create its Claude Managed Agents (beta) agent or environment programmatically. Two rules then apply: do the creation during setup, and store the IDs that come back. Later runs read the saved agent ID and environment ID instead of making new objects. For a Rust codebase, the calls confined to setup are `client.beta().agents().create(...)` and `client.beta().environments().create(...)`.